**An automatic resume failed partway through on my Go message thread. If I retry, do I only pay for the remaining output?**

No. On an Anthropic Go SDK message thread (beta), trying again after an automatic resume fails, or after you leave its stream, starts the call over. Output is billed again, and tools can run again, so account for any tool with side effects. Automatic resumes are the ones the thread performs when `betaresumption.WithResumes` or `ResumeIf` is on the client.

The thread keeps only part of that call: its container, plus its `System` and `Tools` if the call created the thread. Pass the call's other params and its request options again on the retry, and clear `thread.Params.Container` first (or keep just its `Skills`) if the call started that container.